**Changing the verbs on the Claude Code spinner**

Users who want to choose the verbs shown with the Claude Code spinner have a setting for it. Customizable spinner verbs were the addition listed in version 2.1.23 of Claude Code, from January 29, 2026. The name of the setting that release introduced is `spinnerVerbs`.